**I resume conversations in the Claude Agent SDK and add up `total_cost_usd` from each call to get the conversation's cost. Each result only covers its own call, doesn't it?**

That is true only for independent calls. When `query()` calls aren't linked, each result reflects the cost of that one call alone.

Resuming changes the scope. A session is a series of `query()` calls tied together by a session ID passed through the `resume` option, and the results of a resumed call report what the whole session has spent, earlier calls included. If you add the first call's total to the resumed call's total, you count the first call twice. This applies to both the TypeScript and Python SDKs, and the figure is a client-side estimate in either case.